**anthropics/claude-plugins-community and Claude Cowork**

The README of anthropics/claude-plugins-community, a deprecated GitHub mirror of community plugins, has a part titled "Using this marketplace" with separate instructions for Claude Cowork and Claude Code. For Claude Cowork the instruction is a single line: install plugins from claude.com/plugins. The deprecation warning at the top of the same README gives a different address, claude.ai/plugins, as the place to find plugins.